**Design note: how a Connectors Directory submission treats different mistakes**

Errors in a submission to the Claude Connectors Directory have different consequences, from outright rejection to a note passed to reviewers. Four cases show the range, and they suggest an order for preparation work.

**Immediate rejection: a local connector's privacy policy.** A local connector has to include a "Privacy Policy" section in `README.md`, a `privacy_policies` array in `manifest.json` (for `manifest_version` 0.2 and later), and HTTPS URLs to the policies. A missing or incomplete policy gets the submission rejected immediately. Local servers packaged as MCP Bundles (MCPB) are no longer accepted on their own, so a local server reaches the directory inside a plugin.

**Fix before submitting: flagged tools.** The Tools step of the developer portal at claude.ai/directory/manage syncs tools, prompts and resources automatically from the connected server and groups them as read-only or write according to their annotations. When it flags a tool for a missing title or annotation, the repair happens on the server, and it has to happen before submission.

**Removed in review: link entries owned by someone else.** The allowed link URIs list names the destinations a connector may open without Claude's **Open external link** prompt. Each origin and URI scheme on it must belong to the submitting organization. A third party's domain, or a scheme registered to an app the organization doesn't publish, is not permitted, and such entries are taken out during review.

**Shared with reviewers: quality warnings.** The last portal step, Review and submit, displays everything entered for one final check. Quality warnings, for example about very short answers, show up there and travel to the review team along with the submission.